**Admin here. If I push a skill out to everyone in Claude, are people stuck with it?**

They are not. On the Claude Team and Enterprise plans, admins can provision skills centrally for the whole organization from Admin Settings, a capability that Anthropic announced on December 18, 2025. A skill, which teaches Claude a repeatable workflow, is enabled by default for all users once an admin provisions it. Each user can still toggle individual skills off if they choose.